An intercepted JWT from a Linked billing (beta) back end on Claude Platform remains usable by whoever holds it right up to its expiry. The sooner it expires, the smaller that window is. So when the identity provider issues these client assertions for `auth.claude.com`, have it keep their validity brief and inside the issuer's maximum lifetime setting, whose default is 1 hour.